Price ratios and capability gaps between Claude models change when new models ship, so last release's verdict on a smaller model consulting a frontier model may no longer hold. That arrangement, the advisor pairing, needs another check at each release. The comparison for any two-model pairing uses your real tasks and asks two questions: does it do better than the same model with effort lowered, and does it do better than the next model down working by itself?